The guide named "Choosing the right model" teaches how to weigh three factors when selecting a Claude model: capabilities, speed and cost. The current lineup shows why weighing is needed. Claude Opus 5.6 has a base price of $4 input and $20 output per million tokens with Moderate comparative latency, whereas Claude Sonnet 5.6 is priced at $2 and $10 with Fast comparative latency. Claude Platform hosts the guide at https://platform.claude.com/docs/en/about-claude/models/choosing-a-model.